**`server.registerTool()`**

`server.registerTool()` adds a tool to an `McpServer` instance in the TypeScript MCP (Model Context Protocol) SDK 2.0.0 or higher. It takes a name, a config object and an async handler that receives the input arguments. The example weather server fills the config with `title`, `annotations`, `description`, `inputSchema` and `outputSchema`.

```typescript
server.registerTool(
  "get_alerts",
  {
    title: "Get Weather Alerts",
    annotations: weatherToolAnnotations,
    description: "Get weather alerts for a US state.",
    inputSchema: z.object({
      state: z
        .string()
        .length(2)
        .describe("Two-letter US state code (e.g. CA, NY)"),
    }),
    outputSchema: alertsOutputSchema,
  },
  async ({ state }) => {
    // tool logic
  },
);
```

`weatherToolAnnotations` holds hints for hosts, and `alertsOutputSchema` is a zod object.